**Design note: keeping an agent's tool list compatible with preserved thinking**

*Context.* Our agent replays signed `thinking` blocks across turns on the Claude API (preserved thinking). The API's prefix check tests whether the conversation before each block has changed. Our tool list can vary for three reasons, and each gets its own rule.

*Variation by model.* The router may hand a conversation to a second model. Keeping one fixed tool set per model looks stable but is not: if one model prefix-checks thinking blocks written by the other, the differing lists count as a break, and per-model system prompts do too. Decision: those models share a single `system` and a single `tools` value.

*Variation from MCP servers.* With the MCP connector, a server's tool list can differ from one request to the next. Whether that is an edit depends on the thinking blocks involved. It is an edit for Claude Fable 5.2 blocks. It is not one for Claude Fable 5.1 or Claude Opus 5.5 blocks. An integration that ran cleanly on Claude Fable 5.1 therefore needs fresh testing on Claude Fable 5.2. Decision: on every model with preserved thinking, we test the integration or pin the server's tool list where pinning is supported, following "Pin an MCP server's tool list" at `https://platform.claude.com/docs/en/agents-and-tools/mcp-connector.md`.

*Deliberate changes mid-conversation.* The beta `inline-tools-2026-09-15` lets a tool be defined inside a message, which is an append-only form. It is documented for the Claude API, Claude Platform on AWS, Claude Models on Google Cloud (Anthropic managed) and Microsoft Foundry. By-reference tool changes (beta `mid-conversation-tool-changes-2026-07-01`) reach further, covering those four plus Claude in Amazon Bedrock (`bedrock-mantle`) and Google Cloud Vertex AI. Decision: deployments on either of those last two platforms do not depend on inline definitions.